Not all `code_execution_tool_result` blocks in a Claude API response expose `stdout`. These blocks carry code execution output and can occur when a tool such as `web_search_20260209` or later lists code execution in `allowed_callers`. Some of them offer `encrypted_stdout` in place of the usual field, so parsing code should allow for both names. The result that does this is `encrypted_code_execution_result`.